**On-call card: agent work is running in the background and must stop**

This card is for self-hosted Claude Managed Agents with dynamic workflows (beta), where the server runs agent-written scripts as workflow runs. Stopping background work is one of three reasons to adjust the feature. The other two are limiting what one task spends on model requests and disallowing agent-written code outside a sandbox.

**Before acting:** an ended run can't be resumed.

**1. Find the IDs.** List the open runs and note the session ID and run ID.

On Kubernetes, the binary is `/usr/local/bin/cma-server`:

```bash
kubectl -n cma-server exec deployment/cma-server -- /usr/local/bin/cma-server sched -config /etc/cma-server/config.yaml runs
```

When the server values file sets `earlierNames: true`, substitute the earlier object names.

On Docker Compose, work from the directory that holds `docker-compose.yml`. The snippet picks the `linux_amd64` binary on `x86_64` and the `linux_arm64` binary on `aarch64`:

```bash
docker compose exec cma-server sh -ec '
  case "$(uname -m)" in x86_64) plat=linux_amd64 ;; aarch64) plat=linux_arm64 ;; esac
  exec "/opt/cma-server/bin/$plat/cma-server" sched -config /etc/cma-server/config.yaml runs'
```

**2. End the work.** Repeat the same command, swapping the final word `runs` for one of these:

- `end-run <session-id> <run-id>` ends a single run.
- `end-run <session-id> --all` ends every run of that session.

**3. Decide whether the session may continue.** Ending runs does not stop the session's agent from starting a new one. If no further run is acceptable, save the files that you need first, and then archive the session.